Destroying or replacing an RBAC (role-based access control) group managed by the Anthropic Terraform provider deletes it, so by default Terraform refuses to do either. Getting past the refusal takes two steps in order: switch the guard to `false` and apply that change, and only then run the destroy or replacement. The guard is the optional Boolean `deletion_protection` on `anthropic_rbac_group`, which is `true` unless set otherwise and is the resource's only optional argument.